A university's administrative office uses Claude on an Enterprise plan. Tomasz, who manages the account, wants the research analysts to have broader options than the staff who handle scheduling and correspondence. He also wonders whether he could apply one rule to everybody instead.

Model entitlements, a beta feature for Claude Enterprise plans announced on July 1, 2026, allow either approach. They govern two things: which models users have access to, and which effort levels they can use. Each can be set for specific roles or for the whole organization. Tomasz can give the analyst role one set of models and effort levels and the scheduling role a narrower set, or he can choose a single arrangement that covers the entire office. He makes these choices from the model settings page in Admin settings.